A developer building a travel-planning assistant wants it to read hotel pages, and needs to know which links it will be able to open. On Claude Managed Agents (beta), the built-in `web_fetch` tool opens only URLs that have already appeared in the session through an accepted source. There are five:

- The text of a user message, including end-user text that the application relays.
- The description of a `user.define_outcome` event.
- The address of a web search result.
- The text of a page that `web_fetch` returned earlier, provided the full URL is shown and the page is not a PDF.
- The text of a custom tool's result, when Claude called the tool directly and the result is not marked `is_error: true`.

A hotel link that the traveler pastes into the chat therefore counts once it is relayed. A URL that appears only inside a fetched PDF brochure does not qualify through that page.